Before deploying Amazon S3 storage for Claude's Enterprise Frontier Safeguards (EFS) with Terraform, confirm the following:

- The file came from the Claude Console and is unmodified.
- Terraform is at least 1.5, and the AWS provider is 5.x or 6.x, no newer than 6.75.0.
- Your credentials belong to the AWS account that will own the bucket.
- The directory serves this one bucket and holds nothing but the file.
- You have read the plan, on this apply and on every other.

Don't deploy the `customer-bucket-setup.tf` shown in Anthropic's documentation, where Anthropic's AWS organization ID is only the placeholder `o-xxxxxxxxxx`.